A warehouse software team takes over an inventory integration and wants Claude to use the team's own secret in place of one already stored for the same hosts and paths. Adding it fails with `409` and `credential_already_exists`.

In the Claude Tag API, a beta for Claude Enterprise organizations only, credentials belong to a Bundle, and `error.details.credential_id` identifies the one in the way. The team reads it first, since an overwritten secret can't be restored, and then compares the two types.

With matching types, the team updates the existing credential with its secret and settings, sending `null` for each optional field that it doesn't use. If the error arose while updating some other credential, that other one can then be deleted.

With different types, the team deletes the existing credential and resends its request. Deletion can't be undone, and the resent request can still fail with another error.